# Reading Confidence Markers in Claude for Law School Clinics

Claude for Law School Clinics is the `legal-clinic` plugin in Anthropic's claude-for-legal GitHub repository. It serves clinics where law students, supervised by professors, give free legal help. Its skills produce scaffolds, meaning starting points that a student develops and an attorney reviews. So that readers can tell where a scaffold is unsure and where it is asserting something, the skills flag confidence inline with bracketed markers. Each marker is a prompt to verify, and nothing that carries one is trusted as it stands.

The broadest marker sits on every output: `[AI-ASSISTED DRAFT — requires student analysis and attorney review]`. This is a review label for people inside the clinic. It is not part of the client-facing content and must be stripped before anything goes out.

Two further markers grade individual statements. `[UNCERTAIN: specific reason]` appears when the skill is genuinely unsure of a call, for example a minority rule, a debatable issue or a jurisdiction it doesn't know well. The memo, intake, status and draft skills use it. `[VERIFY: claim — check source]` marks a claim stated as likely but not yet verified, such as a citation, a local rule format or a rule statement. The student has to confirm it before relying on it. This marker is used heavily in research-start, draft, status and memo.

Unmarked text needs care as well. The plugin's README puts it this way: "Trust the flags more than the absence of flags." A statement with no flag shows only that the skill is confident. It does not release the student or attorney from checking, because, according to the README, ABA Formal Opinion 512 requires verification regardless.